The nightly job at a museum audio-guide company logged one failure: no workspace exists for the newest gallery, and the response contains `baa_confirmation_required`. The on-call developer wonders how to get the gallery running.

The job was using the Admin API on Claude Platform to create a workspace with Enterprise Frontier Safeguards (EFS), linked to a customer that holds its own bucket. When that request returns `baa_confirmation_required`, the workspace has to be created in the Claude Console instead.

An Organization Admin opens the Workspaces page and follows **Create workspace**. They select **Use this workspace exclusively for one of your customers**, **Enterprise Frontier Safeguards**, the gallery's bucket for both storage settings, and the gallery's key if one was added. The selections deserve a second look before confirming, because the workspace's customer can't be changed or removed and attaching a key is permanent.